Devon, a contractor automating a municipal permit portal, has resized his screenshots, converted coordinates, reordered his prompts and turned on zoom. The agent still does things he can't explain, and he has run out of settings to change.

For this stage, Anthropic's May 13, 2026 guide "Best practices for computer and browser use with Claude" advises inspecting the failures directly. If the model acts unpredictably after the standard click fixes, Devon should log the full transcripts and overlay the predicted clicks on the source screenshots. The purpose is to understand what the model is actually seeing and deciding. The advice applies to the Claude 4.6 family (Opus 4.6, Sonnet 4.6, Haiku 4.5) and Opus 4.7.

He should keep in mind that, according to the guide, some failures aren't about click accuracy at all, such as a dropdown menu that the browser viewport doesn't capture.